**GitHub proxy GraphQL restrictions in Claude Code cloud sessions**

The GitHub proxy, the dedicated proxy for GitHub operations in Anthropic-hosted Claude Code cloud environments, rejects requests to GitHub's GraphQL endpoint. The response is a 403 whose message starts with `GitHub GraphQL is not available from Claude Code sessions` and names the REST fallback:

```bash
gh api repos/{owner}/{repo}/...
```

Subcommands of the `gh` tool that use GraphQL, such as `gh pr` and `gh issue`, receive the same 403.